Four hex codes, `#d4a5a5`, `#b87d6d`, `#e8d5c4` and `#5d2e46`, form a single palette in Anthropic's GitHub repository anthropics/skills. In that order, the codes are named Dusty Rose, Clay, Sand and Deep Burgundy. Together they are the colors of Desert Rose, a theme with dusty, muted tones that belongs to the repository's theme-factory skill.